Ravi is adding a progress bar to his Model Context Protocol (MCP) client for a catering business. When a server pauses an order to ask for a headcount, its reply includes a long string. He suspects the order step is encoded there and wants to decode it, and perhaps trim it before sending it back.

That string is `requestState`, an optional field of the `InputRequiredResult` that a server returns when it needs more input under the Multi Round-Trip Requests (MRTR) pattern of the MCP 2026-07-28 specification. It is opaque and meaningful only to the server. Clients MUST NOT inspect, parse, modify or make any assumptions about its contents. The server encodes whatever context it needs there, and the client echoes it back on the retry. Ravi's client should hold the value untouched, return it with the headcount, and base the progress bar on something else.